**When telemetry stops reaching a destination**

Failed deliveries can cause an organization's telemetry destination to be switched off automatically. From that point it receives nothing, and sending resumes only after an administrator enables the destination again. Anthropic's Compliance API logs the event, naming the destination by a tagged ID like `"tdst_01HX..."` in `telemetry_destination_id`. To find it in the results of `GET /v1/compliance/activities`, look for the type `platform_telemetry_destination_auto_disabled`.